The runtime path of a Claude Managed Agents (beta) application is the code that executes on every run, and it has two tasks: load a stored agent ID and call `sessions.create()`. Agent creation belongs in a separate setup script or behind a guard. A Python SDK version of the guard, with other arguments omitted:

```python
if agent_id is None:
    agent = client.beta.agents.create(model=..., system=..., tools=...)
    agent_id = agent.id  # persist this for later runs

session = client.beta.sessions.create(agent=agent_id)
```